**What happens if I send Claude a 1080p or 4K image? Does the token count just keep climbing?**

It is capped. By default, an image over the model's long-edge limit or its limit on visual tokens (28×28-pixel patches) is downscaled before processing to the largest size that fits, with aspect ratio preserved.

The result depends on the resolution tier. Claude 4.7 and later models are high-resolution, and all others are standard. A 1920x1080 px image becomes 1456x819 px and 1,560 tokens on the standard tier. On the high-resolution tier it isn't resized and costs 2,691 tokens. There, 3840x2160 px shrinks to 2576x1449 px and 4,784 tokens.

One exception exists: oversized screenshots and zoom images returned in a `tool_result` to the computer use and browser use toolsets are rejected with a validation error.